**Q: The invoice-chase skill looks back a full 14 days for recent payments on every processor, PayPal included, right?**

Not for PayPal. In Anthropic's Small Business plugin, the invoice-chase skill's recent-payment check, which looks for customers who have already paid before any reminder is drafted, uses a 14-day window for every source except PayPal. PayPal is queried over 7 days, and over 3 days on a rate-limit retry, because wider windows trigger PayPal's 429 errors. The skill also tells Claude to say in the summary when PayPal ran on the short window.